**Q: We swap the built-in `Bash` tool for our own MCP shell tool through `toolAliases`. I assumed auto mode treats it as just another MCP tool rather than as a shell. Still true?**

That assumption does not hold from version 0.3.348 of the Claude Agent SDK for TypeScript. That release changed auto mode to check an MCP tool that `toolAliases` puts in place of `Bash` in the same way as it checks `Bash` itself.

In practice, when `toolAliases` substitutes your MCP (Model Context Protocol) tool for `Bash`, expect auto mode to apply its `Bash` check to calls made through that tool. The change was specific to auto mode and to an MCP tool standing in for `Bash`.